Nine subsections on adverse events and serious adverse events (AE/SAE), numbered 8.3.1 through 8.3.9, must all be present in Section 8 of a protocol drafted with Anthropic's clinical-trial-protocol skill. Ten statistical subsections, numbered 9.4.1 through 9.4.10, must likewise appear in Section 9. Claude is told to confirm both counts before finalizing, as part of the quality checks for Step 4 of this skill from the healthcare plugin in the anthropics/healthcare repository.